**Q: We're a Python shop. What's the smallest remote MCP server we can run?**

The `build-mcp-server` skill in the mcp-server-dev plugin recommends FastMCP 3.x for Python. Install it with `pip install fastmcp`, then write `server.py`. Here is the skill's scaffold trimmed to one of its two tools:

```python
from fastmcp import FastMCP

mcp = FastMCP(
    name="my-service",
    instructions="Prefer search_items before calling get_item directly — IDs aren't guessable.",
)

@mcp.tool(annotations={"readOnlyHint": True})
def search_items(query: str, limit: int = 10) -> list[dict]:
    """Search items by keyword. Returns up to `limit` matches ranked by relevance."""
    return upstream_api.search(query, limit)

if __name__ == "__main__":
    mcp.run(transport="http", host="0.0.0.0", port=3000)
```

`FastMCP(...)` takes the server's `name` and its `instructions`. The `@mcp.tool` decorator turns a function into a tool, here annotated as read-only, and `mcp.run` starts the server over HTTP on port 3000.